**Response shape of List Federation Issuers**

List Federation Issuers (`GET /v1/organizations/federation_issuers`), a beta organization endpoint of the Claude API, returns an object with two fields:

- `data`: an array of `BetaFederationIssuer` objects, one for each federation issuer on the page.
- `next_page`: a string or null. The string is an opaque cursor for the next page, and null signals that no more results remain.

The cursor is passed back in the `page` query parameter.